The `data.type` field of a Claude Managed Agents webhook names the event, and its first part names the resource involved. The supported values use eight resource prefixes: `session`, `vault`, `vault_credential`, `agent`, `deployment`, `deployment_run`, `environment` and `memory_store`. Half of those prefixes have an `.updated` type: `session.updated`, `agent.updated`, `deployment.updated` and `environment.updated`. The other half (`vault`, `vault_credential`, `deployment_run` and `memory_store`) have none among the supported values.